**Q: I assume sec-default also covers auto mode, since otherwise a plugin could approve at the classifier step whatever got held earlier. Is that so?**

Yes. Claude Code fires `tool.judge` where auto mode is about to ask its classifier, and an allow there could obtain what `tool.check` held. The sec-default mod guards it under the same `allowModsToOverrideDenyRules` option and by the same two runs: the chain as it is, then, if needed, once more with the user tier (a person's installed plugins) left out. A person's plugin's allow never takes the classifier's place. This holds at a dialog too, because the event does not say what stands behind the ask that brought the call there, such as a server's ask rule or a classic hook's ask.